The feature path of quote-build (Claude for Manufacturing plugin), which calculates cut times from the plant's cutting data table, handles two gaps in that table. With no data for the material, it cannot compute a cut time, and the operation's run falls to rung 4, first principles, unless the estimator enters data, making the basis `estimator_entered`. With no row for a tool class such as a reamer or chamfer mill, it times that element on the nearest existing row, names the row as a stand-in, and marks the element rung 4. A handbook SFM or "typical" feed is never used.